**Just got the Playwright server connected in Claude Code. How can I tell Claude is really using it, and what's it good for day to day?**

Give Claude a task that needs a browser:

```text
Use playwright to open https://example.com and tell me the page title
```

Two signs show that the Playwright MCP (Model Context Protocol) server is doing the work. A browser window opens, so you can watch the actions happen. The tool calls in Claude's output also carry the `playwright` server name and the action, such as `browser_navigate`.

For everyday development, point it at your local dev server to check that a page still renders after a change, or have Claude walk through a bug report step by step.